Reading a child organization's role grants for a Connector takes a key that was created for all of the parent's linked organizations and has the `read:org_audit` or `read:compliance_org_data` scope. Such a key names the child, by UUID or `org_`-prefixed ID, in the `organization_id` query parameter of List Connector RBAC Roles, an endpoint of the beta Claude Connectors API for Claude Enterprise. Other keys are confined to their own organization's ID there. The parameter is mandatory on every call for a key that has no organization of its own.